The publication timeline in Anthropic's clinical-trial-protocol skill, part of Section 10.11 Publication and Data Sharing Policy in the preliminary protocols it drafts, names three outputs. The primary manuscript is targeted within 12 months of study completion. Results are also presented at scientific meetings, either orally or as posters. Secondary manuscripts cover exploratory analyses and subgroup analyses.